Yusuf wrote a Claude Code plugin for his research lab, with helper scripts and templates stored inside it. It works on his laptop, but he typed full paths from his own home folder, and a colleague's copy lives somewhere else.

He should replace those paths with `${CLAUDE_PLUGIN_ROOT}`. The command-development reference in the plugin-dev plugin (anthropics/claude-plugins-official) describes it as a special environment variable, available in plugin commands, that resolves to the absolute path of the plugin directory. A path built on it points to the right files across different installations, which makes the plugin portable. The reference calls it essential for plugin operations that involve multiple files.

In practice, Yusuf writes every internal path starting from the variable, for example `${CLAUDE_PLUGIN_ROOT}/scripts/analyze.js` for a script and `${CLAUDE_PLUGIN_ROOT}/templates/report.md` for a template.